**Q: Cowork agent for internal questions. Wiki's connected. Why bother with GitHub?**

GitHub covers two kinds of question that engineers ask all the time: "how does X work" and "who owns X." With the GitHub connector added in Claude Cowork, an "Ask the Company" agent, which answers engineers' questions from company systems, can read your code, your READMEs and your CODEOWNERS files.

That gives Claude the repositories themselves as a place to look and to cite when someone asks how a service behaves or which team is responsible for it. In the same setup, Confluence supplies the documented answers in the wiki and runbooks, so the two connectors cover different ground.